Fewer mistakes and no unsupported claims were the aims Anthropic named when describing how it trained a model on long documents. The approach drew on large amounts of feedback about long document tasks its users value, such as producing a summary of an S-1 length document, and the data contained real tasks carried out on real documents. Anthropic described this training, in an article of December 6, 2023, as part of how Claude 2.1 was built.